**Receiving tool output in an MCP widget**

A tool's result can reach an MCP app widget right after it connects to the host, so the handler that receives the data has to be in place before `await app.connect()` runs. That handler gets the `content` that the server's tool handler returned, and it commonly reads the first item's text as JSON and renders it. The messaging reference in Anthropic's `build-mcp-app` skill (`mcp-server-dev` plugin) calls it the primary data-in path: the `@modelcontextprotocol/ext-apps` handler `app.ontoolresult`.

```js
app.ontoolresult = ({ content }) => {
  const data = JSON.parse(content[0].text);
  renderUI(data);
};
```